`--ignore-scripts` skips Claude Code's npm postinstall step, as do some pnpm configurations, but the platform package holding the native binary still downloads. Reinstalling without the flag fixes this, and so does running the script by hand. Ask first if your organization restricts install scripts. For a local install, run this in the folder you installed to:

```bash
node node_modules/@anthropic-ai/claude-code/install.cjs
```

A global install uses this path:

```bash
node "$(npm root -g)/@anthropic-ai/claude-code/install.cjs"
```